**Q: I'm writing error handling for Claude Tag Bundle updates. Is the HTTP status all I have to branch on?**

There is a more specific value. The Claude API's beta Update Bundle endpoint, `POST /v1/organizations/claude_tag/bundles/{bundle_id}`, which edits a Bundle (a named set of access that Claude can use in a Slack channel or workspace), reports its codes in `error.details.error_code` in the response body:

- HTTP 400: `bundle_attachment_not_supported`, `bundle_on_call`, `cmek_not_ruled_out`, `cmek_operation_unsupported`
- HTTP 403: `api_key_scope_missing`, `claude_tag_writes_not_enabled`, `compliance_configuration_restricted`, `organization_level_scoped_api_key_required`, `remote_sessions_not_enabled`
- HTTP 409: `slack_channel_set_up_settings_conflict`

Several codes share one status, so branch on the code as well as the status. The endpoint can also return the API's general HTTP errors, which means your handler needs a fallback for failures outside these ten codes.